Months compressed into weeks is how Anthropic characterizes COBOL-to-cloud migrations powered by Claude Code. The claim is Anthropic's own, made in its description of a webinar for professional services delivery teams. Such migrations are among the real modernization workflows shown there in live demonstrations of Claude Code. The on-demand session that contains them is "Claude Code for Service Delivery: Learn from Boris Cherny, Head of Claude Code".